Priya wrote a small Claude Code plugin for her team and installed it herself. When it tries to record a usage event, the call is refused, and she wants to know why.

Claude Code's built-in `telemetry` mod, a plugin whose behaviour lives in hooks, places a gate on `telemetry.*`, above both `telemetry.log` and `telemetry.mark`. A `telemetry.log` entry addressed to `collector`, the telemetry collector an operator configured, goes on from any caller. Of the remaining calls, the gate passes those from the built-in tier or the engine, plus an official plugin's row or mark. Every other caller is refused, and if the gate itself throws, the call is refused too.

Priya's plugin is neither built in nor official, so its default `anthropic` entries stop at the gate. An entry addressed this way passes:

```js
$.telemetry.log({ event, props, to: "collector" })
```